**Feeding values from a PDF into a tool call**

Some applications want more than a written answer about a document. A lease-management app, for instance, may need the start date and the monthly rent from a lease PDF handed to one of its own tools. An active Claude model such as `claude-opus-5-6` can pick those details out of the document and supply them as the tool's inputs. The combination that does this in the Claude API is PDF support paired with tool use.